A developer maintains a spreadsheet of the Claude Platform features used in a recipe-and-meal-planning app, with a column for how each one handles data. He is adding a row for a new approach that lets the chat send just the latest user message.

That approach is message threads, a beta feature used by calling `/v1/messages` with the `thread` parameter and the header `message-threads-2026-08-12`. It keeps the conversation on the server for a short time, which makes requests smaller.

In the data column, the correct entry is that message threads are not eligible for zero data retention (ZDR). The API holds a thread's contents in memory and deletes them no more than 1 hour after last use. The other rows need no edits: using message threads does not affect the use of other ZDR eligible features, so the ineligibility applies to requests with `thread`.